Claude is halfway through drafting the final show notes in a planetarium's eclipse-event Slack channel when the nightly cleanup job is due to reach it. The developer assumes that work in progress will be skipped.

Nothing in a removal protects it. Removing a channel through the Claude Tag API (beta, Claude Enterprise organizations only) deletes its Claude Tag sessions and their transcripts, running sessions included. The channel's memory goes too, as do its routines (scheduled tasks) and the artifacts published from it. None of this can be undone.

The API usually refuses a removal while Claude is on, but once a removal goes through, a running session is deleted with the rest. The developer should export any transcripts the team must keep before sending the delete request. Those transcripts name the channel by its agent ID, which is what to match on.